**Forgot to attach a vault when I created my Managed Agents session. I sent an update with `vault_ids` and it was refused. What am I doing wrong?**

The update itself is the problem. In Claude Managed Agents, `vault_ids` is create-only, and session update requests that set it are rejected. Create a new session and include the vaults from the start.

`vault_ids` is an optional array of vault IDs, which have the form `vlt_*`. Vaults supply MCP credentials with auto-refresh, and `environment_variable` secrets that are substituted at egress. In TypeScript, with `vaultId` holding your `vlt_*` ID:

```ts
const session = await client.beta.sessions.create({
  agent: agent.id,
  environment_id: environmentId,
  vault_ids: [vaultId],
});
```